**Q: I run a small shop and I'm new to all this. Which tools do I need connected before Claude can close my month with Anthropic's small-business plugin?**

You need a ledger, meaning the accounting system that holds your books. The plugin's close-month skill accepts MYOB, NetSuite, QuickBooks, Xero, or Zoho Books, and it treats those five as peers, working with whichever one is connected. The remaining tools are optional. Gusto, PayPal, Ramp, Shopify, Square, and Stripe are used when they are connected, and the skill falls back to statement or CSV uploads when they aren't. A shop with Xero connected but no Stripe connection, for example, meets the ledger requirement and can supply its Stripe activity as an upload.